**Recognizing a work queue statistics response**

A Claude API response whose `type` is `"work_queue_stats"` describes an environment's work queue. Next to `type` it carries `depth` (items waiting), `pending` (items being processed), `oldest_queued_at` (a timestamp or null) and `workers_polling` (a count of recently polling workers, or null). Together these five fields make up the `BetaSelfHostedWorkQueueStats` object, which comes back from a call to `GET /v1/environments/{environment_id}/work/stats`, the beta endpoint called Get Queue Statistics.